**Three Console checks for a linked billing app**

For an app in linked billing (Claude Platform OAuth, beta), confirm these points in the Claude Console:

1. It has an operator service account.
2. It has a default workspace, and that workspace isn't archived.
3. The operator service account belongs to that workspace. If not, pick a workspace that includes it, such as the built-in **Default**.

Failing the first check yields the description `the client is not registered for this grant`. Failing the second or third yields an `error_description` that states the workspace problem. In every case the code exchange returns `unauthorized_client`.